**Connected to the warehouse, but working out each request by itself**

After linking the logistics company's BigQuery project to Claude Tag, where staff mention `@Claude` in channels, Mei notices that Claude is figuring out for itself how to shape each request before it answers a dispatcher's question. She considers pasting request examples into every thread.

The missing piece is a plugin. Claude Tag's BigQuery connector gives Claude a route to BigQuery's HTTP API, and it is meant to be paired with a plugin that covers BigQuery so that Claude knows how to form and run queries. With no such plugin, Claude can still reach the API but has to work out the request shape on its own. Mei adds the plugin on the **Skills and plugins** tab of the Claude Tag admin settings, at `https://claude.ai/admin-settings/claude-tag?access=plugins`.